SEP-2322, the Model Context Protocol (MCP) proposal on Multi Round-Trip Requests created 2026-02-03, identified problems common to shared storage and stateful load balancing, the two existing ways of matching a client's reply with an ongoing tool call. Both rely on an SSE stream, which causes trouble in environments that cannot support long-lived connections. Both also keep an instance of the tool in memory on a particular server indefinitely. Elicitation, where the server asks the user for input, suffers most, since the answer may take days or months, or never arrive.